**`transcript_read_server_busy`**

`transcript_read_server_busy` is a value of `error.details.error_code` on a 429 from the Compliance API local session messages endpoint, `GET /v1/compliance/apps/sessions/local/{session_id}/messages` (Claude Enterprise only). It can occur on a very large session, and it does not mean that the organization exceeded a rate limit. The request should be retried: wait the number of seconds given in the `retry-after` header, then send the same request unchanged, keeping the same `page` value if there was one. The endpoint's page-too-large 400 is different, because that request must not be retried.